Cyber Verification Program plans should be raised with your Anthropic account team before you link organizations for Enterprise Frontier Safeguards (EFS, in beta). Linking the internal organization, where staff use Claude, to the one that carries customer traffic can rule out some of the program's access levels. The link also can't be undone, so the conversation belongs ahead of it if you intend to apply for one of those levels.